**Is there a special way to measure whether my Claude moderation prompt is accurate?**

*I've evaluated plenty of ML classifiers, but I figured LLM moderation would need a different methodology.*

Your existing experience applies. Content moderation is a classification problem: each message is assigned a label, such as violation or no violation, or one of several risk levels. You can therefore determine the accuracy of a Claude moderation system using the techniques in the Claude Cookbook's classification recipe, at https://platform.claude.com/cookbook/capabilities-classification-guide.

Before building, create examples of content that should and should not be flagged, including edge cases. Once the system is in production, keep assessing it regularly with metrics such as precision and recall, and use the results to refine your prompts and assessment criteria.